A platform engineer removed a network rule from his agent's starting policy and wonders why he must also write the destination into a second file. The answer lies in how the openshell-policy reference in `anthropics/claude-quickstarts` remembers approvals for Claude Managed Agents sandboxes on NVIDIA OpenShell.

Its tool, agentpolicy, keeps a ledger of every grant ever approved. Promote, the step that turns what sessions used into a diff of `policy.yaml`, would therefore offer the deleted rule again on its next run. A `host:port` line in the profile's `revoked.txt` prevents that. With the line in place, promote skips every grant that reaches the destination, however the rule is named or spelled, and an agent's proposal for that destination waits for a person instead of being approved.

If he later wants the agent to have the destination again, he deletes the line.